`processing-pdfs`, `pdf-processing` and `process-pdfs` are three usable names for the same Agent Skill, one that helps Claude work with PDFs. The first is a gerund (verb + -ing), the form Anthropic suggests considering. The second is a noun phrase and the third is action-oriented; both are acceptable alternatives. A Skill for spreadsheets has a matching trio: `analyzing-spreadsheets` as the gerund, `spreadsheet-analysis` as the noun phrase and `analyze-spreadsheets` as the action-oriented version.